A head of infrastructure bought a tool that ranks security issues, yet the backlog has not moved. She asks what else has to happen before a flaw is truly gone.

The Cogent case study on claude.com says three things must go right, in order: understanding what is actually exploitable, deciding which issues deserve immediate attention, and resolving them. Most security teams, it says, do all three manually. Cogent, a cybersecurity startup serving Fortune 1000 enterprises, automates the full chain. It builds the end-to-end remediation stack itself and then embeds Claude as the reasoning layer at each step. The three steps correspond to the stages that Cogent calls investigation, prioritization and remediation, and ranking covers only the second of them.